Each night a bakery chain's script has Claude pull sales figures through several tools and write a one-paragraph summary for managers. The developer worries that an automatic loop will make it hard to tell which message is the finished summary.

With the Claude API's SDK tool runner (beta), spotting the final turn is easier than in hand-written code. The runner yields each assistant message, and iteration ends when Claude stops calling tools. The last message yielded is the final response, so the script can remember the latest message and email it once the loop ends.

Since the nightly job has no need to intervene between turns, it can skip iteration altogether. Most SDKs offer a one-shot call that runs the loop to the end, named `runner.until_done()`, `runner.runUntilDone()` or `RunToCompletion()` depending on the SDK.